ClaudeForFoundationModels 0.2.4 was released on 2026-12-21 from the anthropics/ClaudeForFoundationModels repository. Its one feature entry concerned models and added three of them together: Opus 5.6, Sonnet 5.6 and Fable 5.2. The release followed version 0.2.3 of 2026-10-07, which had added a single model, `claude-haiku-5-5`. No breaking change was listed for 0.2.4.